**Removed samples and the draft slide in the AI Fluency for Scientists example**

The drug-response example in AI Fluency for Scientists (beta) on Claude Academy turns cell measurements into a lab meeting slide in four steps. Step 1, cleaning the data, outputs a clean table and a list of removed samples. That list goes to step 4, drafting the slide, so the lab can see what was left out. The output of step 4 is only a draft, and the scientist reads it before anyone else sees it.